**Q: The Codacy plugin for Claude Code is just one skill for code review, right?**

No. The Codacy plugin in the Claude marketplace includes six skills, and code review is the job of one of them. The full list:

- codacy-analysis-cli runs local static analysis with the Codacy Analysis CLI.
- codacy-cloud-cli queries Codacy Cloud through the Codacy Cloud CLI.
- codacy-code-review adds Codacy data to pull request reviews.
- configure-codacy tailors Codacy configuration to a project.
- configure-codacy-cloud tunes an existing Codacy Cloud repository's configuration on the cloud.
- setup-coverage sets up test coverage reporting and its upload to Codacy.